# Code review: a client secret helper script for Claude Desktop

A client secret helper script prints the OAuth client secret for a managed MCP server in Claude Desktop. This one was submitted for a server whose identity provider isn't Google, configured in the Enterprise Admin Console. The author planned to save it in each user's home folder and leave **Authorization server** blank.

```sh
#!/bin/sh
echo "Loading secret..."
echo '{"clientSecret": "example-secret"}'
```

**Output.** The status line has to go. Stdout must carry exactly one JSON object of the form `{"clientSecret": "…"}`, and the script must exit with code `0` within 30 seconds. Claude Desktop runs it on each connection to the server and on each background refresh of the sign-in.

```sh
#!/bin/sh
echo '{"clientSecret": "example-secret"}'
exit 0
```

**Location.** A home folder is editable by its user. The script belongs in a folder that only administrators can change, on every device, with its full path entered in **Client secret helper script**. That path is all the console stores, so device management has to distribute the file.

**Missing field.** **Authorization server** can't be blank. Setting either **Client secret** or **Client secret helper script** makes it required. Claude Desktop delivers the secret only to the token endpoint of the issuer in that field, which prevents a compromised or misconfigured MCP server from redirecting the token exchange and the secret to a different server.

**Alternative.** If this organization delivered its Claude Desktop configuration by MDM or a bootstrap server, the script would be optional: such a configuration can hold any identity provider's secret inline in `oauth.clientSecret`. When a configuration file sets both, the script wins.